**Choosing between code and a file for MCP server configuration**

When a Claude Agent SDK application needs external tools from a Model Context Protocol (MCP) server, the server definition can live either in the program or in a config file. To keep it in the program, pass it with the `query()` call: TypeScript uses the `mcpServers` option, and Python sets `mcp_servers` on `ClaudeAgentOptions`. To keep it in a file, write it into `.mcp.json`, which the SDK picks up through `settingSources`.